While Claude Code updates config files in a worktree-isolated session, Owen spots an alarming sentence in the transcript: `This write was blocked because the path is spelled in a form that cannot be safely resolved`. He reaches for the keyboard to stop everything.

He can usually let it run. The block comes from the worktree-isolation guard, which keeps writes and commands in a worktree-isolated session from reaching the shared checkout. The guard couldn't resolve the path Claude used to one verifiable location. The message lists example forms it refuses: a symlink storing a raw dot segment, a network-share or device-namespace shape, or an unreadable ancestor directory.

Claude receives the full message as a tool error and retries with the direct, symlink-free path it names. Owen should step in if the same file keeps getting blocked, by asking Claude to edit the target file through its real path.